**Finding leftover data after a channel is gone from Claude Tag**

Workspace notes that Claude saved from a Slack channel, or files on self-hosted runners, may still exist after the channel leaves Claude Tag. The same goes for some restarted or expired sessions with their transcripts, for artifacts now owned by a person or published before the channel's current ID, and for the memory and other data of a channel shared across an Enterprise Grid. These leftovers are expected limits of channel removal, which Claude Enterprise organizations perform with the beta Claude Tag API.